**Five typical questions behind a probability of success**

How will the control arm respond, given the design and population? What share of the effect seen in an earlier phase will carry over, going by precedent pairs in the same class and indication? How is the trial designed, analysed and powered? Which safety, tolerability and operational risks could end it? Where is the regulatory and clinical bar for success? These are the typical foundations of a trial forecast according to `forecast_scope.md`, the scoping prompt of the Clinical Trial Forecast skill in Anthropic's anthropics/life-sciences repository.